Marek was pasting test prompts by hand to check his Agent Skill. At 20 queries with 3 runs each, that is 60 invocations, which calls for a script. He saves this bash loop and passes his queries file as its first argument; `check_triggered` uses Claude Code's JSON output and is the part to replace for another client:

```bash
#!/bin/bash
QUERIES_FILE="${1:?Usage: $0 <queries.json>}"
SKILL_NAME="my-skill"
RUNS=3

check_triggered() {
  local query="$1"
  claude -p "$query" --output-format json 2>/dev/null \
    | jq -e --arg skill "$SKILL_NAME" \
      'any(.messages[].content[]; .type == "tool_use" and .name == "Skill" and .input.skill == $skill)' \
      > /dev/null 2>&1
}

count=$(jq length "$QUERIES_FILE")
for i in $(seq 0 $((count - 1))); do
  query=$(jq -r ".[$i].query" "$QUERIES_FILE")
  should_trigger=$(jq -r ".[$i].should_trigger" "$QUERIES_FILE")
  triggers=0

  for run in $(seq 1 $RUNS); do
    check_triggered "$query" && triggers=$((triggers + 1))
  done

  jq -n \
    --arg query "$query" \
    --argjson should_trigger "$should_trigger" \
    --argjson triggers "$triggers" \
    --argjson runs "$RUNS" \
    '{query: $query, should_trigger: $should_trigger, triggers: $triggers, runs: $runs, trigger_rate: ($triggers / $runs)}'
done | jq -s '.'
```

Each query yields `query`, `should_trigger`, `triggers`, `runs` and `trigger_rate`. Where the agent client supports it, Marek can stop a run as soon as the agent has consulted the skill or begun working without it, which can significantly cut time and cost.